The `assets/` directory is the second-priority place where Step 2 of Anthropic's clinical-trial-protocol Claude Code skill (anthropics/healthcare) looks for a protocol template, used when the user has not provided one. Claude is told to list every `.md` file there. Exactly one file means it is used automatically. Several files mean the user is asked: "Multiple templates found. Please select: [list templates with numbers]". Either way the choice is marked `"template_source": "directory"`. When no template turns up and none was user-provided, the subskill displays an error and exits.